During a pull request review, Hana, the lead of a small web agency's team, sees that a junior colleague has pasted the secret string for their Claude integration straight into a TypeScript file. It works, and he asks why she wants it changed.

The string is a Claude API key, the credential obtained from platform.claude.com, and anything written in a source file travels with that file into version control. Hardcoding keys in source files is how they end up leaked on GitHub. The place for a Claude API key is an environment file such as `.env.local`, which keeps it out of version control. Hana asks him to move the key there and delete it from the code. With the Anthropic TypeScript SDK, the line that creates the client contains no key at all:

```typescript
const client = new Anthropic();
```